**We never gave the onboarding skill our memo template. What format will the trade study memo come out in, and will I be able to tell?**

You will be told. When the plant's memo template is not available, the trade-study-report skill in the Claude for Manufacturing plugin has Claude fall back to the plant's prior trade studies for format. Failing that, it uses a neutral memo structure. Either way, Claude must say which was used. The reason given is that the gaps list from the `onboarding` skill, its list of what is still missing after setup, promises exactly this degradation. If prior trade studies are also unavailable, the memo takes the neutral structure, and Claude states that the plant's own format was not available.